A junior trademark attorney is handed a letter from opposing counsel packed with statutes and case names. His supervisor asks which of them apply, whether they are still good law, and where each reference in the analysis came from.

The triage memo written by `/ip-legal:cease-desist --receive`, from the ip-legal plugin in Anthropic's claude-for-legal repository, has a "Legal basis cited" section for this. Each citation there gets two inline tags. One flags it for checking by a subject-matter expert:

```
[SME VERIFY: applicability / currency / jurisdiction]
```

The other records its source:

```
[Westlaw / user provided / model knowledge — verify / web search — verify]
```

The template adds a plain instruction: "Do not rely on any citation here without independent check." The skill flags the sender's law for the attorney and does not itself declare a claim valid or invalid.